**Our team keeps breaking one of our API conventions, and I'd love to have the linter catch it. Can the Redocly plugin for Claude write that kind of check, and where would it go?**

The `redocly-lint-rules` skill in the Redocly plugin is built for this case: wanting a convention enforced is one of its listed uses. It implements a Redocly CLI lint rule, and the rule goes in one of two places, either the user's `redocly.yaml` or a custom plugin. The skill works with six kinds of description: OpenAPI, AsyncAPI, Arazzo, Overlay, OpenRPC and GraphQL. If the team's API is described in one of those formats, the skill covers writing a rule for it.